A schedule that looks plausible but quietly violates constraints is worse than no proposal at all, according to the morning report skill in Anthropic's Claude for Manufacturing plugin. Rescheduling is therefore held to a hard limit of one or two traced moves, and re-optimising the whole day is ruled out. Before drafting any move, Claude is directed by `daily-production-report` to read the file that covers this limit, `reference/reschedule-scope.md`.